# How to set up Contextual BM25 hybrid search locally

Contextual BM25, from the Claude Cookbook's contextual retrieval guide (September 13, 2024), adds BM25 keyword ranking to a vector search whose chunks already carry Claude-generated context. The Python code relies on Elasticsearch.

**1. Start Elasticsearch.** It must be running locally before you execute the code, and Docker is the easiest route:

```bash
docker run -d --name elasticsearch -p 9200:9200 -p 9300:9300 \
  -e "discovery.type=single-node" \
  -e "xpack.security.enabled=false" \
  elasticsearch:9.2.0
```

This is a local setup, and it switches Elasticsearch security off.

**2. Check the container.** `docker ps | grep elasticsearch` confirms that it is up, and `docker logs elasticsearch` shows what went wrong if it is not. When port 9200 is taken, run `docker stop elasticsearch && docker rm elasticsearch`.

**3. Search both texts.** Index each chunk's original text as `content` and its generated description as `contextualized_content`, then query the two together so a keyword can match in either:

```python
response = self.es_client.search(
    index=self.index_name,
    query={
        "multi_match": {
            "query": query,
            "fields": ["content", "contextualized_content"],
        }
    },
    size=k,
)
```

**4. Fuse the rankings.** The guide's `retrieve_advanced` function takes the top 150 candidates from semantic search and the top 150 from BM25. It merges the two ranked lists with weighted Reciprocal Rank Fusion and returns the k results that score highest afterward.

**5. Tune the weights.** Semantic search gets 80% of the weight by default and BM25 gets 20%. Experiment with the split to suit your data and use case.